Call and meeting transcripts are named "the richest input" in the discovery extraction reference of the proposal-builder skill, part of Anthropic's Small Business plugin. Discovery here means the information an owner gathers about a customer's job before a proposal is drafted. The reference tells Claude to read a transcript in full, giving as its reason that the useful details are usually in the middle and not in the summary.